**I run big overnight jobs through the Batch API, and I've always wondered about copies. If Anthropic takes a backup, does that copy need its own key setup, or fall back to Anthropic's key?**

Neither. With customer-managed encryption keys (CMEK) on Claude Platform, backups and snapshots inherit your key. The jobs themselves are covered too: Batch API data stored at rest is encrypted with your key, and so is Skills API data stored at rest.

Note the words "at rest." Data that isn't at rest, data with a time to live (TTL) shorter than 24 hours, and data written before your key takes effect are encrypted with Anthropic's key.